**Where's the before-and-after text when someone edits their instructions?**

I'm new to the Compliance API. I can see that a colleague updated their Cowork global instructions, but the event shows no content. Am I missing a parameter?

You aren't missing anything in the request; the values are omitted from these entries. Three update types in a `claude_user_settings_updated` activity record only that an edit took place:

- `conversation_preferences`, for the user's conversation preferences
- `cowork_global_instructions`, for the Cowork global instructions
- `claude_code_pr_steward_instructions`, for the user's own instructions for PR Steward

Each entry carries a `type` and nothing else, with no `previous_value` or `current_value`:

```json
{"type": "cowork_global_instructions"}
```